`k12-lesson-plan-creation`, the agent skill in anthropics/k12-teacher-skills that builds classroom-ready, standards-aligned lesson plans, tells Claude to size student work to the class period. A lesson is divided into phases, each given a number of minutes. The test that the skill's output contract applies is that a typical student finishes the worksheet in the minutes its phase allows.